How to background Claude Code sessions and check on them in agent view

This how-to covers agent view, the screen in the Claude Code CLI that lists all of your sessions, along with the two commands that put work in the background.

Step 1: Put a session in the background. If you are already inside a session and want it to continue out of the way, enter:

```
/bg
```

To launch a new session directly in the background, run this from the CLI:

```
claude --bg
```

Step 2: Open agent view. There are two routes. From inside any session, press the left arrow key. From the CLI, run:

```
claude agents
```

Step 3: Read the rows. Every row stands for one session and carries three pieces of information: the session itself, the last response it gave, and when you last touched it.

Step 4: Respond or attach. Selecting a row lets you peek at that session's last turn, and you can answer inline from there. Pressing Enter attaches you to the session.

These steps can be repeated as often as needed. A session sent away with `/bg` and one started with `claude --bg` both appear in agent view's list, where you can peek at them or attach to them in the same way.